From prompt to printed answer, the Anthropic Rust SDK quickstart uses four statements once the client exists. The first wraps the prompt as a user turn. The second builds the parameters, placing that turn in an array and selecting `claude-opus-5-6`. The third awaits Claude's Messages API response. The fourth prints the text directly, with no iteration over content blocks. In order, the calls are `MessageParam::user`, `MessageCreateParams::builder()`, `client.messages().create` and `message.text()`.

```rust
let question = MessageParam::user("Give me a tip for learning chess openings.");
let params = MessageCreateParams::builder()
    .model(Model::ClaudeOpus5_6)
    .max_tokens(1000)
    .messages([question])
    .build();
let message = client.messages().create(params).await?;
println!("{}", message.text());
```